Lucía, an engineering manager at a bike-sharing company, still sees a timeout listed against the endpoint that receives her team's Anthropic traces. Her engineers say they fixed it yesterday, and she wants to know who is right.

Both may be. The message is `last_error`, which the Anthropic Terraform provider's `anthropic_telemetry_destinations` data source shows under `items.delivery_health.traces` for each telemetry destination. It describes the most recent failed delivery, and `last_error_at` gives its time. The two fields always change together, and a later successful delivery doesn't clear them. An old `timeout` therefore stays visible after a fix.

Lucía settles the question by comparing timestamps. `last_success_at` is the time of the most recent successful delivery. If `last_success_at` is later than `last_error_at`, a delivery has succeeded since that failure.